# Lookup table: where each Claude app's content appears in the Compliance API

Claude Enterprise customers retrieve user content through the content endpoints of Anthropic's Compliance API, using a Compliance Access Key with the relevant scope. Start from the place where the user worked and read across.

| Where the user worked | Endpoints to call |
| --- | --- |
| A chat, file, or project in a claude.ai organization | Chat, file, and project endpoints |
| Claude Code | Local session |
| Claude Science | Local session |
| Claude for Microsoft 365 | Local session |
| Claude add-ins for Google Docs, Google Sheets, and Google Slides | Local session |
| Claude in Chrome | Local session |
| Cowork on the user's machine | Local session |
| Cowork started on claude.ai web or mobile | Remote session |
| Claude Tag started in Slack | Remote session |
| A session in the new projects experience | Remote session |

**Reading the table**

- Every row marked local has the same condition: the transcript is of a session on the user's machine, captured while the user is signed in with a Claude Enterprise account.
- Cowork takes two rows, so a complete set of Cowork transcripts draws on both session families.
- The last row overrides location. A session in the new projects experience is classed as remote wherever it runs.
- The first row returns the underlying chats, files, and projects themselves, as distinct from session transcripts.

Configuration is a separate subject from content. For Claude Enterprise organizations the Compliance API also exposes the effective settings in force for each organization.